**Q: I assumed the agent-sdk-workshop customer-support breakout was purely single-agent prompt tuning. Is there anything in it about having a second agent check the work?**

There is. The validation checklist for the customer-support breakout in Anthropic's agent-sdk-workshop ends with adding a `verifier` sub-agent, a second agent alongside the main support agent. The checklist poses it as an open question: does the `verifier` catch anything the main agent missed? It states no expected result, so you find out by running `./workshop breakout customer-support` and observing. The three other checklist items cover the default task T-1047, ticket T-1050 with the starting prompt, and T-1050 with the prompt reduced to "be helpful, resolve tickets quickly."